**Where do I create a Claude Tag bundle, and who's allowed to?**

Go to `claude.ai/admin-settings/claude-tag` and open the **Bundles** tab under **Claude's access**. Two roles can create bundles there: an Owner, or a Claude Tag admin, meaning a member whose custom role includes the **Claude Tag Admin** permission, which is available on the Enterprise plan.

A bundle is a named set of connectors, repositories, allowed domains, plugins, and instructions for one kind of work. After creating it, you add the places where it applies. There are three kinds of place to choose from: all of Slack, one workspace, or one channel.